**Q: I assumed a tool-calling response from Claude would contain only the tool call, but mine has a sentence of text first. Is that normal?**

Yes. When Claude calls the text editor tool through the Messages API, `content` can hold a short `text` block and then a `tool_use` block. The response's `stop_reason` is `"tool_use"`. An example from `claude-opus-5-6`:

```json
{
  "id": "msg_01XAbCDeFgHiJkLmNoPQrStU",
  "model": "claude-opus-5-6",
  "stop_reason": "tool_use",
  "role": "assistant",
  "content": [
    {
      "type": "text",
      "text": "I'll help you fix the syntax error in your primes.py file. First, let me take a look at the file to identify the issue."
    },
    {
      "type": "tool_use",
      "id": "toolu_01AbCdEfGhIjKlMnOpQrStU",
      "name": "str_replace_based_edit_tool",
      "input": {"command": "view", "path": "primes.py"}
    }
  ]
}
```

Find the call by its `type` rather than by taking the first block. Its `id` identifies the call, `name` gives the tool, and `input` holds the command and path.